An agent should not be able to mark a test as passing before it has looked at proof, such as a screenshot or a console log. Anthropic's repository anthropics/cwc-long-running-agents enforces that rule in its example Claude Code config by denying the passing mark until such evidence has been Read. Two hooks cooperate to do it, namely `.claude/hooks/track-read.sh` and `verify-gate.sh`.